**Q: Wouldn't it be safest for a custom skill to ask my permission at every single step?**

The `build-agent` skill in Anthropic's Small Business plugin advises against that. It says every step that sends, spends, publishes or deletes needs an approval gate, meaning a pause for the owner's permission, and so does every step where the owner hesitated. Beyond those, it warns against gating everything, since a skill that asks permission nine times is worse than doing the task by hand. Its guidance is to gate the consequential and the ambiguous steps and let the rest run. For where gates belong and how to phrase them, the skill points Claude to `reference/skill_authoring.md`.